**Q: I keep retrying, but Claude Code still says `Your Claude session has expired` and won't load my organization's settings. How can I log in if no session will open?**

Retrying won't help with this cause, because the sign-in stored on your machine is no longer valid, and your organization's settings have to load before a session can start. You can sign in without opening a session:

1. In the dialog, select **Sign in again**, which closes Claude Code.
2. In your shell, run:

```
claude auth login
```

That command works even while sessions can't start, so the blocked session doesn't stop you from renewing the sign-in.